# Worked example: reading a GitHub repository resource

A developer wants to know which repository and branch a Managed Agents session has attached. In the Claude API (beta), one session resource is retrieved with Get Session Resource, `GET /v1/sessions/{session_id}/resources/{resource_id}`. Suppose the call succeeds with status 200 and returns Anthropic's sample body:

```json
{
  "id": "sesrsc_011CZkZCKr6eXym1gWMPdQiu",
  "created_at": "2026-03-15T10:00:00Z",
  "mount_path": "/workspace/example-repo",
  "type": "github_repository",
  "updated_at": "2026-03-15T10:00:00Z",
  "url": "https://github.com/example-org/example-repo",
  "checkout": {
    "name": "main",
    "type": "branch"
  }
}
```

*What kind of resource is it?* The top-level `type` is `"github_repository"`.

*Which repository?* The `url` field points to `https://github.com/example-org/example-repo`.

*Which branch?* The nested `checkout` object has `name` set to `"main"` and its own `type` set to `"branch"`. The key `type` appears twice in this body, once for the resource and once for the checkout, so the two should not be confused.

*What is the mount path?* The `mount_path` value is `/workspace/example-repo`.

*How is the resource identified?* Its `id` opens with the prefix `sesrsc_`, followed by `011CZkZCKr6eXym1gWMPdQiu`.

*When was it created and updated?* The fields `created_at` and `updated_at` are timestamps, and here both hold `2026-03-15T10:00:00Z`.

Those answers use all seven top-level fields of the sample: `id`, `created_at`, `mount_path`, `type`, `updated_at`, `url` and `checkout`. The developer concludes that the session has `example-org/example-repo` on branch `main`.